**Protocol version 2026-07-28 and background jobs in Claude Managed Agents**

Protocol version 2026-07-28 is one of two things to check on an MCP server before expecting it to run long calls in the background for an agent in Claude Managed Agents. The other is support for the MCP Tasks extension. Servers with both work with MCP Tasks, the feature that Anthropic released in beta on December 9, 2026.